A genealogy research assistant runs on Claude Fable 5.1, and its owner keeps postponing the upgrade on the assumption that a newer model carries a higher rate per token.

The rates go down. Claude Fable 5.1 and Claude Mythos 5.1 charge $10 USD per million input tokens and $50 USD per million output tokens. Claude Fable 5.2 and Claude Mythos 5.2 charge $8 and $40. The multiplier for cache reads, meaning prompt-cache hits and refreshes, is unchanged across these four models at 0.025 times the base input price. On the 5.2 models that gives $0.20 per million tokens. The owner can update the input and output cells in her cost model and leave the cache-read formula alone. That multiplier is stated for these four models, not for every Claude model.